**Worked example: from a vague request to a verified fix in `primes.py`**

A developer has a Python script that won't run and an application that gives Claude the text editor tool (`str_replace_based_edit_tool`), which lets Claude view and edit files through the Messages API.

Her first draft of the prompt reads "Can you fix my code?" It identifies no file and no issue, so she replaces it with: "There's a syntax error in my primes.py file that prevents it from running. Can you fix it?" Specifics like these help Claude locate the correct file and make a fitting change. Had the project spanned several directories, she would have included the directory as well, just as "Can you check my utils/helpers.py file for any performance issues?" improves on "Review my helper file".

Suppose the resulting edit request adds a missing colon:

```json
{
  "command": "str_replace",
  "path": "primes.py",
  "old_str": "    for num in range(2, limit + 1)",
  "new_str": "    for num in range(2, limit + 1):"
}
```

The application applies the replacement and then checks the file, since changes made by Claude should be verified:

```python
def verify_changes(file_path):
    try:
        if file_path.endswith(".py"):
            with open(file_path, "rb") as f:
                ast.parse(f.read(), file_path)
            return "Syntax check passed"
        return "No checks defined for this file type"
    except (OSError, SyntaxError, ValueError) as e:
        return f"Verification failed: {e}"
```

Calling `verify_changes("primes.py")` opens the file in `"rb"` mode and hands its bytes to `ast.parse`. If the file now parses, the result is "Syntax check passed". A remaining syntax error would be caught and returned with the prefix "Verification failed:", as would an `OSError` or `ValueError`. For a README or another non-`.py` file, the helper answers "No checks defined for this file type". The developer can also run her tests to confirm that the script works as expected.